# Timeline of one Zoom Team Chat chatbot request

The Team Chat samples reference in the Zoom plugin for Claude (a partner-built plugin in anthropics/knowledge-work-plugins) describes one lifecycle common to all the official Zoom sample chatbots it analyzes. It has seven steps.

1. **A user acts.** The trigger is a slash command, a button click or a message.
2. **Zoom sends a webhook.** This HTTP request goes to the Bot Endpoint URL.
3. **The server verifies the signature.** Every analyzed sample performs this check, reading the headers `x-zm-signature` and `x-zm-request-timestamp`.
4. **The server responds 200.** It does so immediately.
5. **The server processes the request.** This work runs asynchronously.
6. **The server calls external APIs,** if the request needs them.
7. **The server sends a chatbot message back to Zoom.**

Steps 4 and 5 follow the rule "Respond immediately, process async", which the reference illustrates with this handler:

```javascript
app.post('/webhook', (req, res) => {
  // Respond immediately
  res.status(200).json({ success: true });

  // Process asynchronously
  processWebhookAsync(req.body).catch(error => {
    console.error('Async processing error:', error);
  });
});
```

The call to `processWebhookAsync(req.body)` has no `await`, and the attached `.catch` logs any failure. The 200 response at step 4 and the chatbot message at step 7 are therefore separate events.

Reversing steps 4 and 5 gives synchronous webhook processing, in which the handler runs `await longRunningProcess()` and only then responds. The reference marks that order as an old pattern not to use, because it may time out. The pattern to use sends the 200 first and follows it with `longRunningProcess().catch(console.error)`.